Night-shift dispatchers at a tow-truck service rely on Claude in Slack, so their developer wants to know how many deployments a move to another channel takes and when Claude will be unavailable.

Replacing a Claude Tag channel in Terraform needs three applies to the `anthropic_beta_claude_tag_slack_channel` block:

1. Set `deletion_protection = false`. If Claude is on in the old channel, also set `enabled = false`.
2. Put the new channel's IDs in `slack`.
3. Set `deletion_protection = true` and give `enabled` the value that the new channel needs.

When the first apply includes `enabled = false`, Claude is off in the new channel between the second and third applies, so running those two close together shortens the gap. The second apply permanently removes the old channel with its sessions and memory. The Claude Tag API is in beta and restricted to Claude Enterprise organizations.